A consultant has a client deck open on her laptop and a list of chores before a morning meeting: confirm the slides match the firm's look, add a slide about the project team, and write two new slides. She wants an assistant that acts on the file in front of her.

The auxi plugin, listed in the Claude marketplace, fits this job. It lets Claude work directly in the PowerPoint presentation a user has open, and it does so through the auxi add-in for PowerPoint. The listing names three kinds of work: checking brand compliance, inserting bios, tombstones and library slides, and generating new slides. She adds it from its marketplace page with "Add to Claude". It needs an active auxi license and PowerPoint with the auxi add-in installed, running and signed in, with a presentation open; inserting library material also needs an admin to have set up the content library.